`mail.port` sets the port of the SMTP server that a self-hosted Claude Managed Agents server connects to for risk detection alerts. Its environment variable is `CMA_MAIL__PORT`, and its default is `587`. The setting isn't one of the three required email settings, so you can leave it out when the SMTP server listens on port 587.